**Q: LSEG plugin: full list of slash commands?**

The LSEG Financial Analytics Plugin, a partner-built plugin in Anthropic's anthropics/financial-services repository, has eight slash commands:

- `/analyze-bond-rv` for bond relative value
- `/analyze-fx-carry` for FX carry trades
- `/research-equity` for equity research snapshots
- `/analyze-swap-curve` for the swap curve
- `/analyze-option-vol` for option volatility
- `/review-fi-portfolio` for fixed income portfolios
- `/macro-rates` for a macro and rates dashboard
- `/analyze-bond-basis` for bond futures basis

Every command is backed by a corresponding skill, which provides deep domain knowledge for that kind of analysis.